**Who is alice, and can I message the agent from the browser?**

*Mock sign-in is up on my self-hosted Claude Managed Agents Compose stack. What URL do I visit, which user do I choose, and is the console only for viewing?*

Use a browser on the same machine as the stack:

1. Open `http://127.0.0.1:8400/`.
2. Click **Continue with SSO**.
3. Select **alice**, the demo administrator.
4. In the sidebar, select **Sessions**, and then select your session.

The session page does more than display history. It updates as the agent works, and you can send the agent a message from it. Keep this setup to throwaway data, since the mock sign-in provider gives an administrator's token to anyone who reaches it.